Reviewing a colleague's integration guide, a technical writer finds steps, button names, an error string and a plan comparison all run together in plain paragraphs. He wants a rule for which formatting goes with which kind of content.

Anthropic's customer-support plugin sets such rules in its `/kb-article` skill, which Claude follows when drafting knowledge base articles. Headers at the H2 and H3 levels break content into scannable sections. Numbered lists are for sequential steps, and bullet lists are for non-sequential items. Bold marks UI element names, key terms, and emphasis. Code blocks hold commands, API calls, error messages, and configuration values. Tables present comparisons, options, or reference data. Callouts or notes carry warnings, tips, and important caveats. Under these rules, the writer would number the steps, bold the button names, put the error string in a code block, and turn the plan comparison into a table.